**We have a flag blaming the supplier, but nobody has signed off, and another cause still looks more likely. Does sourcing go ahead?**

The `supplier-escape-to-alternate-source` skill in Claude for Manufacturing handles those as two cases. The supplier-caused flag is the record saying that a named vendor caused a defect. If it arrives unapproved, the chain blocks and reports the flag as needing an owner. The other case is evidence pointing at the supplier while the leading root-cause candidate is something else. The flag carries `is_leading_candidate` and `competing_candidates` for exactly this, and Claude is told to proceed as an exploratory search and label it as one. Without approval, though, the flag is not acted on.